A developer maintaining an issue-triage-and-fix bot on Claude Fable 5.1 has kept replies limited to 16,384 tokens for months with no visible drop in results. A colleague insists that a limit this low always wrecks coding agents.

The output cap, the per-turn ceiling on generated tokens, did not hurt on every workload Anthropic tested. On a 100-problem subset of SWE-bench Pro, Claude Fable 5.1 at its default effort solved 94 problems with a 16,384-token cap and 94 with a 64,000-token cap, one run per cap. On Anthropic's separate internal repository tasks, by contrast, a 16,384-token cap ended 117 Claude Fable 5.1 attempts, of which only 9 passed. The effect depends on the workload, so the way to settle the argument is to run the bot's own tasks at both caps and compare how many are solved.